# Worked Example: A CSV Job with MCP Credentials in Claude Managed Agents

A developer wants a Claude Managed Agents session to analyze `data.csv` with help from an authenticated MCP (Model Context Protocol) server. The job needs no web access. All calls use the Python SDK's `client.beta` namespace.

During setup, the agent was created with the server declared in `mcp_servers`, an `mcp_toolset` entry, and this toolset entry, whose `default_config` enables the tools under the `auto` permission policy while `configs` switches off both web tools:

```python
{
    "type": "agent_toolset_20260401",
    "default_config": {"enabled": True, "permission_policy": {"type": "auto"}},
    "configs": [
        {"name": "web_fetch", "enabled": False},
        {"name": "web_search", "enabled": False},
    ],
}
```

No secret went into `mcp_servers`. The server's credentials sit in a vault, a store of credentials for MCP server URLs, and the session attaches it. With `agent`, `environment` and `vault` already in place, the developer uploads the CSV in binary mode and starts the session:

```python
with open("data.csv", "rb") as f:
    file = client.beta.files.upload(file=f)

session = client.beta.sessions.create(
    agent=agent.id,
    environment_id=environment.id,
    async_tools={"type": "enabled"},
    resources=[{"type": "file", "file_id": file.id, "mount_path": "/data.csv"}],
    vault_ids=[vault.id],
)
```

`resources` places the upload at `/data.csv` by citing `file.id`, and `vault_ids` supplies the authentication.

Later the developer inspects the run and archives it:

```python
session = client.beta.sessions.retrieve(session_id=session.id)
print(session.status, session.usage)
client.beta.sessions.archive(session_id=session.id)
```

To look across sessions, `client.beta.sessions.list()` would serve. Deletion is a different method from archiving: `client.beta.sessions.delete(session_id=session.id)`.